**From sales to counsel: who uses commercial-legal**

A salesperson or BD staffer can triage an NDA on their own before pinging legal, and a procurement team can keep up with renewals and receive stakeholder summaries. A paralegal or contracts manager does first-pass review, NDA triage and renewal tracking, while commercial counsel review vendor agreements, route escalations and produce the summaries. These four roles make up the intended audience of the Commercial Counsel plugin (`commercial-legal`) in Anthropic's claude-for-legal GitHub repository.